A platform engineer at a shipping company is writing a checker for her team's Claude Messages API tool definitions. One field lists permitted callers, and she wants her checker to flag any misspelled entry.

The field is `allowed_callers`, an optional array found on a custom `Tool` and on `WebFetchTool20250910`. It accepts four values: `"direct"`, `"code_execution_20250825"`, `"code_execution_20260120"` and `"code_execution_20260521"`. Three of them carry the dates of code execution tool versions. The 20250522 code execution version has no matching value in the list, so her checker should flag it. Because the field is optional, a definition that leaves it out is still well formed. A web fetch entry with two of the values looks like this:

```json
{
  "type": "web_fetch_20250910",
  "name": "web_fetch",
  "allowed_callers": ["direct", "code_execution_20260120"]
}
```